**My response shows `usage.output_tokens` higher than the `max_tokens` I sent. I thought that was a hard cap on the whole request, so is this a bug?**

It is expected behavior when server tools are involved. In the beta Claude Messages API (`POST /v1/messages`), `max_tokens` limits each call to the requested model, not the request as a whole. A request that uses server tools can call the model more than once, and each of those calls has its own `max_tokens` limit. As a result, `usage.output_tokens` can exceed `max_tokens`. If your code assumes the output count never passes `max_tokens`, revise that check for requests that use server tools.